**Briefing: operations, errors and types for organization invites in the Claude API**

*Operations.* The Invites resource among the Claude API's organization endpoints offers four operations. Create Invite is POST `/v1/organizations/invites`, and List Invites is GET on that same path. Get Invite is GET `/v1/organizations/invites/{invite_id}`, and Delete Invite is DELETE on that path.

*Errors.* Four error codes are documented for the resource, and every one of them uses HTTP status 400. Each error includes a `details` object with its own named type, and that object repeats the `error_code` of the error:

- The `already_member` error has details of type `AlreadyMemberErrorDetails`.
- The `cannot_invite_emails_with_unverified_domains` error has details of type `CannotInviteEmailsWithUnverifiedDomainsErrorDetails`.
- The `email_domain_not_allowed` error has details of type `EmailDomainNotAllowedErrorDetails`.
- The `invite_already_exists` error has details of type `InviteAlreadyExistsErrorDetails`.

An `AlreadyMemberErrorDetails` object, for instance, has this shape:

```json
{ "error_code": "already_member" }
```

*Actor type.* Besides the four details types, the resource defines `OrganizationInviteActor`. This is a union type, so a value matches one of several variants. The variants include `OrganizationInviteAdminAPIKeyActor`, `OrganizationInviteServiceAccountActor` and `OrganizationInviteUserActor`, and there are two more beyond those. Code that branches on the variant of an `OrganizationInviteActor` therefore has five cases to consider, since the three named here are only part of the union.